After a pause in file checking, an AI security server that used to receive whole files from Inference hooks (Claude Enterprise, file checks in beta) gets file frames without them. The cause is how two switches interact. Pausing meant turning **Check files** off, which also disabled the option that adds the file to each frame, and resuming doesn't bring that option back. To restore it, turn on **Send file content** as a separate step.